# Design note: nightly import of connector usage

**Goal.** Copy per-connector usage, broken out by RBAC (role-based access control) group, into an internal dashboard each night.

**Endpoint.** The job calls Get Connector Usage in the Claude API, `GET /v1/organizations/analytics/connectors`, a beta analytics endpoint that returns an organization's metrics per connector for a day or a range, ordered by connector name by default and paged by cursor.

**Credentials.** The endpoint is offered only to organizations on a Claude Enterprise plan. The job's API key needs the `read:analytics` scope.

**Which days to fetch.** Data usually becomes available one day late, and the lag differs between queries. If the job asks for a day that isn't ready, the error names the latest available day, so the job imports up to that day and tries the rest on its next run. Published figures may still be revised by a few percent during the following days, so each run fetches recent days again and overwrites the stored rows.

**Paging.** The job sets `limit=1000`, the maximum (the minimum is 1 and the default 100). It copies each response's `next_page` into the `page` parameter of the following request and never parses or builds that cursor, since it is opaque.

```
GET /v1/organizations/analytics/connectors?date=2026-06-10&group_by[]=rbac_group_id&limit=1000
GET /v1/organizations/analytics/connectors?date=2026-06-10&group_by[]=rbac_group_id&limit=1000&page={next_page}
```

**Totals.** The dashboard doesn't add group rows together. A user is attributed to each group held at any time during the UTC day, so groups overlap and their sum can exceed the organization's real total. A second, ungrouped request supplies that total.